SEP-2575, SEP-2567, SEP-2322, SEP-2260 and SEP-2549 are Final Standards Track Specification Enhancement Proposals (SEPs) on state and request flow in the Model Context Protocol (MCP):

- SEP-2575 "Make MCP Stateless", created 2025-06-18
- SEP-2567 "Sessionless MCP via Explicit State Handles", created 2026-03-11
- SEP-2322 "Multi Round-Trip Requests", created 2026-02-03
- SEP-2260 "Require Server requests to be associated with a Client request", created 2026-02-16
- SEP-2549 "TTL for List Results", created 2026-04-09